**Anatomy of a `computer_toolset_20260801` call**

Declaring `computer_toolset_20260801` in the `tools` array of a Claude API request gives Claude 17 member tools, each of which is one desktop action. Claude invokes a member with a `tool_use` block. The block's `name` is the member, `"toolset_name": "computer"` marks it as part of the toolset, and `input` carries that member's parameters only. An `action` field is not part of the input.

```json
{
  "type": "tool_use",
  "id": "toolu_01Sb4g7TkY9wLu3pX6zM8eQc",
  "name": "key",
  "toolset_name": "computer",
  "input": { "text": "Tab", "repeat": 4 }
}
```

Claude Opus 4.7, Claude Opus 4.6, Claude Sonnet 4.6 and Claude Opus 4.5 support computer use only through the earlier `computer_20251124` version, which requires a beta header.